**The Binder Gauntlet developability reference panel**

Binder Gauntlet, in Anthropic's anthropics/life-sciences GitHub repository, is a guide and skill for designing and checking de novo miniprotein binders. Its back-tests page, `backtests.md`, supplies a yardstick for developability: descriptor ranges computed for 24 public reference proteins, of which 16 are marketed or clinical-stage. A design dossier can be read against these ranges. The values are calculated from sequences and structures, and none is a laboratory measurement.

On several basic properties, the full set of 24 and the subset of 16 have the same limits. Both run from 58 to 363 residues and from 6.5 to 38.4 kDa. Both have isoelectric points from 4.04 to 9.24, a charged-residue fraction from 0.13 to 0.34, and 0 to 9 chemical liability motifs. Net charge at pH 7.4 differs at the low end, spanning −12.2 to 5.54 for all 24 and −9.59 to 5.54 for the 16.

A design that falls outside a range has earned a closer look and has not received a verdict. On some rows, outside is the better side, as with less hydrophobic surface or fewer liabilities. The page adds that "sixteen survivors validate no threshold" and that de novo miniproteins have no validated computational developability rule set. Their clean liability counts and balanced charge arise partly by construction, which is real but does not make them "more developable than anakinra". Solubility, expression, aggregation, stability and protease resistance must be measured, because descriptors flag these risks and cannot clear them.

Pharmacokinetics is not predicted at all. At this size, the page says, format determines it and sequence does not: the kidney filters an unmodified protein this small within hours, and half-life comes from an Fc, an albumin binder or a polymer.